# Briefing for the Attorney Reviewing a /policy-drafting Draft

**Subject:** Output of the `policy-drafting` skill, employment-legal plugin, Anthropic's anthropics/claude-for-legal repository.

**What arrives.** The document has three parts: the Core Policy, the State Supplements and a set of internal Drafting Notes that must come out before the text goes into the handbook. The notes follow this template:

```markdown
## Drafting Notes (internal — remove before handbook insertion)

- **Jurisdictional scan:** [which states checked, which have variance]
- **Conflicts with existing handbook:** [none | list]
- **Law currently shifting:** [any state where this is in flux]
- **Review cadence:** [when to revisit — annual, or when X happens]
```

**What the skill has Claude check beforehand.** The final workflow step is a cross-check with three questions. Does the policy conflict with something already in the handbook? Does it promise more than the company intends to deliver? Does it create a contract by accident? The skill treats a policy as a promise and says courts hold employers to handbook promises. It also notes that some states regard handbook policies as contractual, so it calls for the standard "this is not a contract" language when the handbook lacks it.

**What remains with the reviewer.** The output is labeled "Draft, not a policy in effect." Before rollout, a licensed attorney, solicitor, barrister or other authorised legal professional in the jurisdiction reviews it, edits as needed and takes professional responsibility. The skill gives two reasons: in several states a published handbook policy can bind the company as a contractual promise, and wage, leave and accommodation policies are routinely read against the employer. The draft is not to be published or distributed unreviewed.